A QA engineer writes a test that registers a fixed API key for an MCP server and asserts that the reply repeats everything he sent. The assertion fails on every run because one field has disappeared.

The test expects too much. In the Claude API's Managed Agents beta, a `static_bearer` vault credential stores a static token for an MCP server, such as an API key or personal access token. The request to POST `/v1/vaults/{vault_id}/credentials` includes `token`, but the response's `auth` object contains only `type` and `mcp_server_url`. The bearer token is not returned. A correct expected value for `auth` is:

```json
{
  "mcp_server_url": "https://example-server.modelcontextprotocol.io/sse",
  "type": "static_bearer"
}
```

His test should compare those two fields and drop the check on `token`.